**Which of forty server names will survive the upgrade?**

A C# developer at a hotel group has forty named tool servers, one per property, attached through the MCP connector. Several names contain dots or accented letters, and she wants to know before release day whether Claude Sonnet 5.6 will take them.

She can test directly: send Claude Sonnet 5.6 a request that lists those servers. The model rejects a name that is empty, too long or has an unsupported character, with a 400 error that gives the limits. Short names of ASCII letters, digits, hyphens and underscores don't need the test.

A rejected server has to be renamed in two places: `mcp_servers` and `tools`, which are `McpServers` and `Tools` in C#. Java and PHP use `mcpServers`, and Go uses `MCPServers` and `Tools`. Conversations already running also need `server_name` updated in earlier `mcp_tool_use` blocks.